**Code review: a Go chat loop using Claude API compaction (beta)**

A pull request adds compaction, a beta feature that can return a summary in a compaction block, to a service built on the Anthropic Go SDK. The author also plans to clear old thinking. The request currently sets this:

```go
Betas: []anthropic.AnthropicBeta{"compact-2026-01-12"},
```

**Comment 1, history handling.** The description says the assistant turn will be rebuilt with `NewBetaAssistantMessage`. The SDK has no function of that name. Convert the response from `client.Beta.Messages.New` directly, where `params` is the `anthropic.BetaMessageNewParams` value and `resp` is the response:

```go
params.Messages = append(params.Messages, resp.ToParam())
```

**Comment 2, debug output.** The detection logic is correct, since a type assertion on `AsAny()` identifies the block. The print statement is the problem:

```go
if c, ok := block.AsAny().(anthropic.BetaCompactionBlock); ok {
    fmt.Println(c)
}
```

Printing `c` writes out the block with its summary, and a compaction summary may contain secrets. Record only that the block arrived:

```go
for _, block := range resp.Content {
    if _, ok := block.AsAny().(anthropic.BetaCompactionBlock); ok {
        fmt.Println("compaction block")
    }
}
```

The same rule covers anything the service displays to its users.

**Comment 3, the planned thinking edit.** `compact-2026-01-12` does not enable `BetaClearThinking20251015EditParam`. That edit type, like `BetaClearToolUses20250919EditParam`, requires `context-management-2025-06-27`. The constant `anthropic.AnthropicBetaContextManagement2025_06_27` names that beta.